**Why does `type` appear twice in my Claude Managed Agents environment config?** I'm new, and I can't tell whether `"limited"` is an alternative to `"cloud"`.

They answer different questions and sit at different levels:

```ts
config: {
  type: "cloud",
  networking: { type: "limited" },
}
```

The outer field, `config.type`, chooses where tools execute: `"cloud"` for Anthropic's infrastructure or `"self_hosted"` for a container that you control. The inner field, `config.networking.type`, chooses the network policy, where `"limited"` means deny by default and `"unrestricted"` means full egress apart from a general safety blocklist. So `"limited"` accompanies `"cloud"` and never replaces it. When the outer value is `"self_hosted"`, the `networking` block has no effect, because egress is under your control.